The Python worker for a brewery's inventory assistant runs on the developer's laptop but fails at an import line on the build machine, which has an older set of packages.

The worker wraps an internal Model Context Protocol (MCP) server as custom tools for Claude Managed Agents (beta), and it connects using this import:

```python
from mcp.client.streamable_http import streamable_http_client
```

That name needs `mcp` 1.24 or later. Version 1.24 renamed the function from `streamablehttp_client` to `streamable_http_client`, adding an underscore between the first two words, so earlier releases have the old spelling. Installing with a version floor fixes the build machine:

```bash
pip install "anthropic[mcp]" "mcp>=1.24"
```

The same import, and the same minimum, apply to the Python script that lists the server's tools and declares them on the agent.